**Search terms for auditing a Claude Opus 4.1 codebase before switching to Claude Opus 5.6**

A text search finds several Messages API settings that Claude Opus 5.6 rejects. The same list serves Claude Opus 4.5 code.

**`temperature`, `top_p`, `top_k`.** Any of these sampling parameters can produce a 400 error, and setting the default value is no protection. Delete them and describe the behavior you want in the prompt. Claude Opus 4.6 code needs this edit too.

**`assistant` in the final message.** Prefill means ending a request with a partly written assistant turn. Claude Opus 5.6 answers such a request with a 400 error. Use system prompt instructions or structured outputs, which hold a response to a JSON schema.

**`output_format`.** This deprecated structured outputs parameter gives way to `output_config.format`. Look at how each match sends it:

| How it is sent | Result |
|---|---|
| Request body | 400 error, unless the `structured-outputs-2025-11-13` beta header is present |
| Schema dictionary, Python SDK v1.0 and later | `TypeError` from the SDK |
| Pydantic model given to `parse()` or `stream()` | Works as is with no beta header, since the SDK sends `output_config` |

**`computer_2025`.** This matches `computer_20251124` and `computer_20250124`, earlier computer use versions that fail with a 400 error. On the Claude API, the message begins `'claude-opus-5-6' does not support tool types:` and identifies the offending type. In Python, call `client.messages.create` with this entry, which has no `name` and no display size:

```python
tools=[{"type": "computer_toolset_20260801"}]
```

Remove the earlier version's beta header at the same time. Code from Claude Opus 5, 4.8, 4.7, 4.6 and Claude Sonnet 5 has to adopt this toolset as well, and each agent loop needs updating to match.